**Tips in the `/deploy-checklist` skill**

The `/deploy-checklist` skill, part of the Engineering plugin in Anthropic's knowledge-work-plugins repository, closes with three tips. "Run before every deploy" covers even routine deploys, on the reasoning that checklists prevent forgotten steps. "Customize once, reuse" asks the user to describe their stack so that the deploy process carries over to later runs. "Include rollback criteria" advises deciding when to roll back before the deploy, not during it.